A data engineer receives a machine log whose times read like 23:40 with no indication of time zone, and she has to decide whether to assume local time before passing the events along.

In Claude for Manufacturing (anthropics/claude-plugins-official), the handoff contracts, which define the data passed between skills, do not allow that assumption. Every timestamp carries its zone, and no naive timestamp, meaning one without a zone, crosses a contract boundary. A producing skill that reads a naive source first resolves it against the source clock declarations in the `## Plant context` block. Where it cannot resolve the time, it emits the field as unresolved rather than assumed. Time handling is defined in `skills/onboarding/reference/time-config.md`.